**The two causes of `terminated`**

`terminated` has two causes in Claude Managed Agents (beta): the session hit an unrecoverable error, or it was archived. In both cases the session has ended. Successful completion is not a third cause. When the agent completes its work, the session moves to `idle`, the status for an agent that is waiting for input.